`first_id` and `last_id` close out a Get chat messages response (`GET /v1/compliance/apps/chats/{chat_id}/messages`) in the Claude Compliance API, next to `has_more`. They are pagination cursors. In the documented example they are encoded strings, unlike the `claude_chat_msg_...` IDs on the messages themselves:

```json
{
  "has_more": false,
  "first_id": "eyJtc2dfdXVpZCI6ICIwZjcwYjA2Ni0uLi4ifQ==",
  "last_id": "eyJtc2dfdXVpZCI6ICJhNGUwYjE3Mi0uLi4ifQ=="
}
```

On the request side, `limit`, `after_id` and `before_id` page through a very long chat. Leaving out `limit` returns all messages in a single response. The endpoint is open to Claude Enterprise organizations only.